Priya maintains a data pipeline, and the notes file she wrote for Claude has grown into pages of general advice such as "write clean code." She wants a standard to judge it against.

The claude-md-management plugin, in Anthropic's claude-plugins-official GitHub repository, includes a skill called claude-md-improver. Its templates.md reference gives four key principles for a CLAUDE.md file, the file that holds project memory for Claude:

- **Concise**: dense, human-readable content, with one line per concept when possible.
- **Actionable**: commands should be copy-paste ready.
- **Project-specific**: the file documents patterns unique to this project, not generic advice.
- **Current**: all information should reflect the actual state of the codebase.

Against that list, Priya's "write clean code" line fails the project-specific test. She removes it, trims each remaining idea to a line, and checks that every command can be pasted and run as written.